**How is thinking from past turns accounted for? We run both Claude Sonnet 5.6 and Claude Haiku 4.5 and I'm building a cost model.**

On either model, thinking from earlier turns never counts toward `max_tokens`. The rest depends on whether the model keeps or strips those thinking blocks. Claude Sonnet 5.6 keeps thinking from all earlier turns by default, so those blocks use the context window and the Claude API bills them as input. Claude Haiku 4.5 keeps only the turn in progress by default and strips earlier blocks once you send a user message that isn't a tool result. Stripped blocks use no context window and aren't billed. Your cost model needs an input line for past-turn thinking on Sonnet 5.6 and none on Haiku 4.5.